Luis, a bookkeeper on a paid Claude plan, had enabled usage credits in Usage settings so that month-end work wouldn't be interrupted. Deep into a reconciliation, "Approaching session limit" was still on his screen past the point where he expected credits to take over. He stopped typing, believing he had been cut off.

He hadn't been. The warning about approaching a limit may still be showing at the moment usage switches to usage credits, the pay-as-you-go pricing that takes over when a plan limit is reached. It can look like a stop, but work continues.

Luis only has to send his next request. Once it goes through, the message changes to "Now using credits." Credits keep working until he reaches his monthly spend limit or his balance runs out with auto-reload off.